**Q: I lead an engineering team, so I'm curious: did building Respiro change anything at Kostiantyn Vlasenko's day job, and did the engineers go along with it?**

It did change his job. After building Respiro with Claude Code, Vlasenko, a project manager, began committing code releases and directly shipping features at Mythical Games. He also shared his Claude folder and workflows with the engineering team, and he said most came back calling the workflow much better than what they had. As a result, Mythical had a small internal team delivering work entirely through Claude as of Anthropic's May 1, 2026 profile. The transition was not frictionless for everyone. "It's hard for some engineers to switch the mindset of not completely controlling every line of code," Vlasenko said.